While an async tool call is still running, an empty reply from the Claude Messages API is handled by the async tools procedure for empty responses, not by prompting Claude to go on. In other cases, first keep text blocks from directly following tool results, and avoid resending the empty reply unchanged. Only if empty replies persist should a new user message such as `{"role": "user", "content": "Please continue"}` be appended. That message is called a continuation prompt, the last resort among Anthropic's three best practices for empty responses with `stop_reason: "end_turn"`.